**Can we ship Claude's orchestration mode sample as is, or what's missing for real workloads?**

The Python sample, which has `claude-opus-5-6` fan tasks out to parallel subagents through the Claude API, is small on purpose. A harness for real workloads typically adds three things:

- **Sandboxed orchestration scripts:** the model writes a short program that runs in an isolated interpreter, instead of supplying only a flat list of subtasks.
- **Durable journaling:** the local JSON file gives way to a store that outlasts process restarts and tolerates concurrent writers on different machines.
- **Budget enforcement:** subagent launches are counted over the entire session and stopped at a hard cap.

Its bash tool is also unsandboxed, so add sandboxing before going beyond local experimentation.